A 403 Forbidden response from the Claude API carries the error type `permission_error`. One of its causes is that the organization or workspace the credential belongs to is not allowed to perform the requested operation. The error is not retryable, so sending the same request again does not help. To resolve it, open the Console and review the organization's access and the workspace settings.